Repository work calls for built-in tools such as `bash`, while the web tools can stay off unless the job needs the web. A GitHub agent in Claude Managed Agents (beta) running `claude-opus-5-6` can be set up that way: tools on by default, `web_fetch` and `web_search` disabled, GitHub MCP tools alongside. The settings belong to the `agent_toolset_20260401` entry, shown in Python:

```python
agent = client.beta.agents.create(
    name="GitHub Agent",
    model="claude-opus-5-6",
    mcp_servers=[{"type": "url", "name": "github",
                  "url": "https://api.githubcopilot.com/mcp/"}],
    tools=[
        {
            "type": "agent_toolset_20260401",
            "default_config": {"enabled": True, "permission_policy": {"type": "auto"}},
            "configs": [
                {"name": "web_fetch", "enabled": False},
                {"name": "web_search", "enabled": False},
            ],
        },
        {"type": "mcp_toolset", "mcp_server_name": "github"},
    ],
)
```